# Worked example: deep-subset matching in the Anthropic SDK accumulator fixtures

The shared accumulator fixtures in anthropics/anthropic-sdk-php test the code that builds one message from a stream of events. For each case, `<case>.json` holds the expected accumulated message in non-streaming shape. Tests assert that this expected message is a deep subset of the message actually accumulated from the stream. Four rules define the match, one for each kind of expected value, and the situations below apply them.

| Expected value | Actual value | Result | Rule |
|---|---|---|---|
| An object with two keys holding scalars | An object with both keys and equal values | Match | Every expected key must be present and match recursively |
| An object with a key holding a string | An object without that key | Failure | The expected key is missing |
| An array of two elements | An array of three elements | Failure | Arrays must have the same length |
| An array of two elements | Two elements, each matching the one at its position | Match | Arrays are matched element-wise |
| A scalar | A different scalar | Failure | A scalar must equal the actual |
| `null` | JSON null | Match | `null` is a wildcard for "no value" |
| `null` | An absent key | Match | Same wildcard rule |
| `null` | A language's zero value | Match | Same wildcard rule |

The last three rows come from one rule. An expected `null` matches any encoding of "no value", and `fixtures/README.md` names three such encodings: JSON null, an absent key, or a language's zero value. The object rule is recursive, so a value nested inside an expected object is checked by whichever of the four rules fits its kind.